Before judging any clause of a vendor contract, a reviewer needs the basics. Is it an MSA (master services agreement), SaaS subscription, professional services deal, license or something else? Is the company the customer, as Anthropic's commercial-legal plugin assumes, or is a flag needed? Will the counterparty negotiate (a startup) or not (a BigCo)? What are the annual or total value, length and renewal mechanics? Is the DPA (data processing agreement) attached, linked by URL or missing, and is the order form separate or integrated? Claude is instructed to answer these from one fast read in Orient, Step 1 of the vendor-agreement-review skill.